# Plugin shares in the Claude Plugins API

A Plugin in a Claude Enterprise organization is either member-owned or organization-owned, and the two kinds are described differently. A member-owned Plugin has shares, which record who its owner has shared it with. An organization-owned Plugin has installation settings instead of shares.

The List Plugin Shares endpoint reports the shares of one member-owned Plugin:

```
GET /v1/organizations/plugins/{plugin_id}/shares
```

The path parameter `plugin_id` is the Plugin's ID, which begins with `plugin_`. Shares come back with the most recently granted one first. Asking this path about an organization-owned Plugin produces a 404, because such a Plugin has no shares to list.

Each share points at a target, and a target takes one of three shapes:

| Target `type` | Who the Plugin is shared with | Extra field |
|---|---|---|
| `organization` | Every member of the organization | None |
| `rbac_group` | One RBAC Group | `rbac_group_id` |
| `organization_member` | One member | `user_id`, the member's User ID |

The Plugins API can read shares but cannot change them. Members give and withdraw shares in claude.ai, so a tool built on the API can report who a Plugin is shared with but cannot add or remove a share. Every share in the list was given by the Plugin's `owner`, which answers the question of who granted it.

Only Claude Enterprise organizations can use the Plugins API. Claude Platform (Claude Console) organizations do not have it, and neither do organizations with HIPAA readiness enabled.